Before each question reaches the agent, a film festival's planning app looks up the relevant screening notes itself. The developer built the agent on Managed Agents and intends to attach those notes, each labelled with a title and link, to the event that carries the visitor's question.

Labelled passages of that kind are search results, sent as `search_result` content blocks. The plan has to change, though, because Managed Agents doesn't accept these blocks in `user.message` events. A tool result is the only way for them to enter a session.

The lookup therefore becomes a custom tool, and the app returns the notes in a tool result such as a `user.custom_tool_result` event. Every block must include `citations`, with `enabled` set to `true`. Even then, `agent.message` events don't include citations. Placing pre-fetched `search_result` blocks directly in a user message is a Messages API option.